# Design note: how keys interact with a text selection in Claude Code fullscreen rendering

In fullscreen rendering, a research preview of the Claude Code CLI, text selection lives inside the application. Claude Code therefore decides, key by key, whether a highlighted selection survives. The rules below describe the normal prompt view.

**Keys that keep the selection.** `Esc` carries out its usual job, such as interrupting the running response or dismissing an open dialog, and the highlight remains. `PgUp`, `PgDn`, `Ctrl+Home`, and `Ctrl+End` also leave it alone, as does an arrow, `Home`, or `End` key combined with `Shift`, with `Alt` or `Option`, or with `Cmd`, `Win`, or `Super`.

**Keys that change it.** `Shift` with an arrow extends the selection. At the top or bottom edge, `Shift+↑` and `Shift+↓` scroll the viewport. `Shift+Home` and `Shift+End` reach to the beginning or end of the current line.

**Keys that clear it.** Everything else drops the selection, including unmodified arrow keys, `Enter`, and typed characters.

**The override.** The `selection:clear` action ships with no default binding. A key bound to it always clears the selection, even when that key is `Esc` or another one that would normally preserve it.

**Copying.** While text is selected, `Ctrl+c` copies instead of cancelling. Releasing the mouse copies automatically unless Copy on select is toggled off in `/config`. With it off, `Ctrl+Shift+c` copies by hand, and so does `Cmd+c` on terminals supporting the kitty keyboard protocol, including kitty, WezTerm, Ghostty, and iTerm2.